**Incident review (hypothetical): a report generator that lost its files after `pause_turn`**

*System.* A service calls `claude-opus-5-6` on the Claude API with web search and the code execution tool. Both are server tools, which the API runs in a server-side agentic loop. On long turns the API can pause that loop and return `stop_reason: "pause_turn"`. The service does not enable the Resumable Messages beta.

*Finding 1: the wrong handler.* The service routed `pause_turn` to its `tool_use` handler, which looked for client tools to run. These stop reasons call for different replies. A paused response goes back as-is. A response where a server tool call waits on a client tool call ends with `tool_use` instead, and that case is continued with `tool_result` blocks for the client tools.

*Finding 2: a trimmed `tools` array.* Continuations omitted web search. A paused turn can end on a `server_tool_use` block whose tool has not run, and the API returns a validation error when that tool is missing. The same mistake after a mixed server and client turn yields a 400 with an ending like ``but no `web_fetch` tool was provided``.

*Finding 3: no container ID.* Paused responses included a `container`, as code execution responses do. Because the service never sent the ID back, each continuation ran in a new container, and files written earlier in the turn were lost.

*Finding 4: overwritten history.* A continuation can pause again, and the service kept only the newest paused response. Continuations contain only new content, so dropping an earlier one discards its work and can cause a 400 error.

*Fixes.* Resend identical tools and the container ID, retain all paused responses in `messages` in order, inspect `stop_reason` on every response, exit on any other value, and cap the continuation count.